**Q: We use Claude through two cloud offerings, Claude Platform on AWS and Anthropic-managed Claude Models on Google Cloud, both with Legacy ZDR. Is the path to EFS the same for each?**

Yes, the step is identical. With Legacy ZDR (Zero Data Retention) on Claude Platform on AWS or on Claude Models on Google Cloud (Anthropic managed), you create a new workspace and select **Enterprise Frontier Safeguards** while creating it.

Enterprise Frontier Safeguards (EFS) is in beta and limited to eligible organizations. It applies from the time your setup takes effect, and data written earlier remains where it was written until it expires.